**Q: How do I hold everyone on Opus 5.5? Claude Code, Bedrock, zero data retention needed.**

Set the `ANTHROPIC_DEFAULT_OPUS_MODEL` variable in Claude Code's managed settings, giving it an Amazon Bedrock model ID for Claude Opus 5.5. One such ID is `us.anthropic.claude-opus-5-5`, where `us.` is a cross-region inference profile prefix. If your sessions use Mantle, leave the `us.` prefix off the ID.

The pin is half of what zero data retention takes. You also need to stay on Opus 5.5 until your AWS or Anthropic account team confirms your account, and ask them to confirm that zero data retention is in effect for Opus 5.5 and any other model your sessions use.